**Q: Months after setup, how can anyone tell which document a value in the Claude for Manufacturing profile was taken from?**

Check the `### Documents read at setup` table. It has one row per file from onboarding Step 2, and it exists so that a later run can tell where a value came from. The columns are File, Identified as, Fed and Status. In the template's example, Fed names the onboarding steps, and a file that could not be identified shows as being on the gaps list:

```markdown
### Documents read at setup

| File | Identified as | Fed | Status |
|---|---|---|---|
| Fairview shifts 2026.pdf | Shift calendar | Step 4 | confirmed |
| scan_0412.pdf | Unidentified | - | on gaps list |
```